**Who changed it, and how fast: two Security posture rules compared**

Of Anthropic's five sample attestation rules for Security posture, three look at what happened: a risk was accepted, a control was attested as Failed, or an attestation ended automatically. The other two look at the people involved. Like the rest, they read Compliance API Activity Feed activities stored in a security information and event management (SIEM) system and start from `type == "org_security_control_attestation_updated"`.

The allowlist rule judges each activity by itself:

```sql
type == "org_security_control_attestation_updated"
AND actor.type != "system_actor"
AND NOT (actor.type == "user_actor" AND actor.user_id IN allowed_user_ids)
```

The burst rule judges activities as a group:

```sql
type == "org_security_control_attestation_updated"
AND actor.type == "user_actor"
| group by organization_uuid, actor.user_id over a sliding 1 hour of created_at
| where count(distinct id) >= 10
```

| | Allowlist rule | Burst rule |
|---|---|---|
| Question | Was the editor expected? | Was the pace unusual? |
| Fires on | A record, change, repeat save, or clear by any actor other than a listed `user_actor` or a `system_actor` | One `user_actor` reaching the threshold within the window |
| You supply | `allowed_user_ids`, kept in the SIEM | A threshold and window drawn from your own activity; 10 and 1 hour are examples |

Both identify people by `actor.user_id`. An allowlist should not use `actor.email_address`, which holds the address the person had when the activity was recorded.

The burst rule counts by `created_at`, so it measures the person's pace and not your ingestion's. It counts across everything stored, yet alerts only when a group includes an activity stored since the last run, which lets a late arrival complete an earlier burst.